Bringing new employees on board, offboarding those who leave, granting just-in-time access, and handling everyday employee requests are the tasks that one Claude Marketplace listing says its product automates, along with others it does not name. The product making that claim is Serval, an AI-native service management platform for IT and enterprise service teams that is powered by Claude.